**Q: Who built FreshTrak, and what was holding it back before Claude?**

Mark Mollenkopf, Director of Software Engineering at Mid-Ohio Food Collective, built FreshTrak. Its first iteration came 17 years before Anthropic's case study on the Food Collective. The system records pantry visits so that every neighbor is welcomed with the same consistency and clarity and never has to repeat information already shared. Bandwidth was the constraint. Mollenkopf described dot voting on ideas with Chief Innovation Officer Nick Davis for almost a decade: "We could only ever go after a fraction of them, because there was time, there was money, there was knowledge. Hundreds of them are rolled up in cardboard tubes in the corner of my office."